An architect named Ingrid has linked Claude to her online calendar and documents, and both times she was sent to a sign-in page. Now a coworker describes an add-on for Claude that runs on his own computer, and she can't tell whether it is the same sort of thing.

Both are Claude connectors, but of two kinds. The majority are remote: services that you sign in to, which matches what Ingrid did for her calendar. Her coworker's add-on is a local connector. It is a desktop extension, it comes packaged as an MCP Bundle (MCPB), and it runs on the user's computer within the Claude desktop app.

The distinction tells her which app to use. Remote connectors are supported on claude.ai on the web, in the desktop app and in the mobile app. To use the local one, Ingrid installs it as a desktop extension in the Claude desktop app.